**Display running, handlers written, results built. What's left?**

We're hand-implementing the computer use tool (`computer_toolset_20260801`) on the Claude API. A teammate thinks we're finished, since we can already execute whatever a response asks for.

**Answer:** One piece remains: the agent loop. It wraps your action handlers and the code that processes tool calls, and it repeats the exchange with Claude. On each pass, your application runs the computer calls in the response, sends the `tool_result` blocks back in a `user` message, and reads the next response.

The exit condition is a response with no member tool calls, meaning no `tool_use` blocks for members such as `screenshot` or `left_click`. If your loop can run only one action per round trip, set `disable_parallel_tool_use` to `true` in `tool_choice`, which limits each turn to at most one member call.